Absent from the list, and 404 when requested: that pair of results is how the Compliance API treats a certain class of sessions that ran on users' machines. A Claude Enterprise reviewer will not see such a local session when listing, and calls to the retrieve or messages endpoints for it return the 404 status. The sessions handled this way are those for which zero data retention (ZDR) is in effect.